**Q: Checking something before I rely on a status report from the integration-management skill: the contract statuses come from the tracker, and Claude isn't rereading the contracts each time. Have I got that right?**

You have. The integration-management skill in Anthropic's corporate-legal plugin says it does not read contracts in real time during status reporting. At report time it reads the post-closing integration tracker, not the contracts, so a contract's status in the report is whatever the attorney has updated in the tracker. Reports are generated with the `--report` flag, and changes get into the tracker through the `--update` flag, either by telling Claude what changed or by uploading a status document.